**The session lifecycle in Zoom's React SDK**

In `@zoom/videosdk-react`, the React hooks library for the Zoom Video SDK, one hook is responsible for the complete lifecycle of a video session: `useSession`. The Zoom plugin, a partner-built Claude plugin in Anthropic's knowledge-work-plugins repository, documents its signature as follows.

```tsx
const { isInSession, isLoading, isError, error } = useSession(
  topic,           // Session topic/ID
  token,           // JWT authentication token
  userName,        // Display name
  sessionPassword, // Optional session password
  sessionIdleTimeoutMins, // Optional idle timeout
  {
    disableVideo: false,
    disableAudio: false,
    language: "en-US",
    dependentAssets: "Global",
    waitBeforeJoining: 0,     // Delay before auto-joining
    endSessionOnLeave: false, // End session when host leaves
  }
);
```

Arguments are positional. First comes the topic or ID that identifies the session, then a JWT token for authentication, then the name to display. The fourth and fifth slots, a session password and an idle timeout in minutes, are optional. The sixth is an options object.

That object has six settings. `disableVideo` and `disableAudio` concern the two media types. `language` takes a value such as `"en-US"`, and `dependentAssets` a value such as `"Global"`. `waitBeforeJoining` sets a delay before the automatic join, while `endSessionOnLeave` controls whether the host's departure ends the session.

Four fields come back from the hook:

| Field | Type | Meaning |
|---|---|---|
| `isInSession` | boolean | The user is in the session now |
| `isLoading` | boolean | The join is under way |
| `isError` | boolean | An error occurred |
| `error` | Error | The error object, if any |

None of these fields lists the people in the call. That job belongs to a separate hook, `useSessionUsers()`, which gives real-time access to every participant with reference stability. Its result is an array of Participant objects whose fields include `userId`, `displayName` and `bVideoOn`.